Removing a plugin from an organization is done with a DELETE request to /v1/organizations/plugins/{plugin_id}. Go programs using the Anthropic Go SDK make that request through `client.Organization.Plugins.Delete`. Unlike the `New`, `Get`, `Update` and `List` methods on the same resource, this one is called without any query or body struct: the context and plugin ID are all it accepts. What comes back is an `*anthropic.DeletedPlugin`.

```go
deleted, err := client.Organization.Plugins.Delete(ctx, pluginID)
```